Every Monday, a market analyst called Hannah needs one written overview of a topic. Nobody will ask a follow-up question, and she does not want a web service left running all week. For the research agent in Anthropic's claude-cookbooks repository, the Tier 1 Local Docker guide describes ephemeral mode for this case.

Ephemeral mode means one prompt, one process, then exit. No server is started. The guide recommends it for job-shaped work, such as batch processing or one-off analysis, where there is no conversation to resume. Hannah's Monday overview fits because each run stands alone. She supplies her question through the `PROMPT` environment variable, and the process ends after that prompt. If she later wanted the agent to remember earlier turns, she would switch to hybrid mode, the path that runs a server with persisted sessions.